Where does a beta name go when a Go program creates a Claude Message Batch, the asynchronous way to run many Messages API requests? It belongs on the struct that creates the batch through `client.Beta.Messages.Batches`. Take `output-300k-2026-03-24`, a beta allowing `max_tokens` up to 300,000 on supported models (Claude Opus 5.6 and Claude Sonnet 5.6 are not among them). The name is listed in a `[]anthropic.AnthropicBeta` slice, assigned to `Betas` on `BetaMessageBatchNewParams`.

```go
batch, err := client.Beta.Messages.Batches.New(ctx, anthropic.BetaMessageBatchNewParams{
    Requests: requests,
    Betas:    []anthropic.AnthropicBeta{"output-300k-2026-03-24"},
})
```